**What did the cookbook's agent do with a threat it couldn't score from what it knew? Did it just guess a likelihood?**

For threat T9 in the sample output, it did not guess. The Claude Cookbook recipe "The vulnerability detection agent" (April 22, 2026) shows a refined threat model from `claude-opus-4-7` on the Python Claude Agent SDK. T9 describes the demo CLI `canary` being, or becoming, the registered handler for a file extension or MIME type, so that double-clicking a download invokes it and nobody has to coach the user into a shell command.

The agent rated the impact critical but marked the likelihood "unknown without deployment config; flagged for owner". It also kept an open question asking whether any installer or desktop entry registers `canary` as a handler.